**Getting Claude to answer again and fix its mistake**

Tomás, an event planner, pressed the thumbs-down button on a seating summary that Claude wrote in Slack, because it listed the wrong venue. The button muted the thread, so Claude stopped posting there. He still needs the summary and is about to retype everything in a new thread.

He can stay where he is. Claude Tag, which is Claude working in Slack, comes back to a muted thread in two ways. One is the unmute command, sent inside the thread:

```text
@Claude !unmute
```

The other is to @-mention Claude there with the next request. Since Tomás wants a corrected answer, the mention suits him: he @-mentions Claude in the thread and says what was wrong, for example "@Claude the venue is the Harbor Hall, please redo the summary." That mention also unmutes the thread, so no separate `!unmute` is needed.